Construction on the Harbor Street parking garage is finished, and the contractor's project software is closing out the job. During the build, an agent posted daily site summaries to the foreman's Slack with tokens kept in a credential store set up for that one project. The closeout routine, written in Java, should now retire the store.

On Claude Managed Agents that store is a vault, the object that holds MCP server credentials for sessions. The Anthropic Java SDK retires one with `archive`, which lives under the beta namespace and takes the vault's ID:

```java
client.beta().vaults().archive(vault.id());
```

The method belongs to `vaults()` itself, one level above the nested `credentials()` calls. The argument is the `vlt_...` identifier that `vault.id()` returned when the vault was created, so the contractor's software saves that value with the project record and passes it in at closeout.